**Lowering the cost of large context in the Claude API**

An application that puts a lengthy document in its system prompt and sends repeated questions about it submits the same bulky input each time. The Claude API offers a way to cut that expense by caching the large context. This feature is called prompt caching, and a Messages API request opts in through the `cache_control` setting.